Code that marks an Access Transparency event as committed just because the Activity Feed reported a log position for it has skipped a required step. In Anthropic's beta transparency log (Compliance API), commitment is established by verifying an inclusion proof, which demonstrates that this specific event occupies its position under a signed checkpoint of the log. The reported position, counted from zero, only says where to look. It arrives on the feed event in the field `transparency_log_leaf_index`.